**`ANTHROPIC_WORKSPACE_ID` and its Helm counterpart**

`ANTHROPIC_WORKSPACE_ID` supplies the workspace ID in a Docker Compose deployment of an MCP tunnel, and `api.wif.workspaceId` does the same for Helm. Set the matching one when the tunnel uses programmatic access and was created outside the organization's default workspace. Also add the federation rule's service account to that workspace, since the Tunnels API authorizes against its workspace memberships. MCP tunnels on Claude Platform are in research preview.